**Q: If I set `inference_geo` to `"us"` on my Claude Managed Agents agent, that means its data is stored in the US too, yes?**

No. `inference_geo` (beta header `managed-agents-2026-04-01`) controls only where the agent's tokens are processed, meaning the geography that serves its model requests. It says nothing about where the agent's data is stored or what the agent can read.

Storage geography is a separate workspace setting called `workspace_geo`, and it is immutable. Pinning an agent to `"us"` does not alter it. The two settings together answer the questions a compliance review asks: `inference_geo` covers where processing happens, and `workspace_geo` covers where data is stored.